**`sshHostAllowlist` grants session access to jump hosts too**

`sshHostAllowlist` in Claude Desktop makes every listed host a place where users can start an SSH remote session, including a host that was added only as a jump host (bastion). A session started there receives the organization's inference credential, in deployments where Claude Desktop passes one. For that reason, an administrator should list a jump host only if users may also run sessions on it.